`managedMcpServers` is the Claude Desktop on 3P configuration key, set through MDM or a bootstrap server, that lists the MCP servers an administrator deploys to users. Its value is a JSON array with one entry per server:

```json
[
  {
    "name": "internal-search",
    "transport": "http",
    "url": "https://mcp.example.corp",
    "oauth": true,
    "toolPolicy": { "search": "allow", "delete_document": "blocked" }
  },
  {
    "name": "ticketing",
    "transport": "http",
    "url": "https://tickets.example.corp/mcp",
    "headersHelper": "/opt/corp/bin/corp-sso-token",
    "headersHelperTtlSec": 900
  }
]
```

The first entry uses OAuth, allows the `search` tool, and blocks `delete_document`. The second gets its request headers from a helper executable. That `headersHelper` path is written for macOS and Linux devices.